**Refusal token sent without the earlier blocks**

A Resumable Messages refusal token doesn't guarantee continuation. On the Claude API (beta), when the retry's `messages` has none of the turn's complete blocks, the other model starts again instead of taking over. The same happens when no block completed before the refusal. Because the turn begins anew, server tools can run again. The client discards the turn's earlier blocks and sends `container` the way the first request of the turn did.